**How do I take down an embedded web view I drew in a Zoom app?**

Call `clearWebView(options)`, one of the Layers API methods in the Zoom Apps SDK (`@zoom/appssdk`). The API reference in the Zoom plugin's zoom-apps-sdk skill, in the GitHub repository anthropics/knowledge-work-plugins, shows it taking a single option, `webviewId`:

```javascript
await zoomSdk.clearWebView({ webviewId: 'my-view' });
```

The same reference draws a web view with `drawWebView`, and its example uses the identical ID:

```javascript
await zoomSdk.drawWebView({ webviewId: 'my-view', x: 0, y: 0, width: 400, height: 300, zIndex: 2 });
```

The clearing call in the example carries no position, size or `zIndex`; `webviewId` alone names the view.